Picking up an old runbook, a site reliability engineer named Oskar copies a federation rule ID from it and tries to turn that rule on for a fresh workspace. The request comes back with HTTP status 400.

One thing to check first is whether the rule has been archived since the runbook was written. The Claude API's Add Federation Rule Workspace endpoint, `POST /v1/organizations/federation_rules/{federation_rule_id}/workspaces`, enables a workload identity federation rule for a workspace, and it rejects archived rules with 400. If the ID from the runbook points to an archived rule, sending the same request again will not help. Oskar needs to pass the `federation_rule_id` of a rule that is not archived and that belongs to his organization, along with his `org:admin` OAuth access token.